When an agent in an NVIDIA OpenShell sandbox proposes a network rule, the proposal stays pending until something decides it. In the openshell-policy reference for Claude Managed Agents, that decision falls to a reviewer service on the sandbox host, `agentpolicy grow`. Judgement from a model can be added but is optional. It comes from a Managed Agents session that runs without a worker and has a single custom tool, `decide`, and the architecture document calls this session the reviewer agent.